**`permissions.blockWritesOutsideWorkingDirectories`**

The Claude Code setting `permissions.blockWritesOutsideWorkingDirectories` blocks writes to paths that fall outside the session's working directories. While it is on, writes to Claude Code settings files are blocked as well. A refused write produces one of these messages:

```
<path> is outside <dirs>; the permissions.blockWritesOutsideWorkingDirectories setting blocks writes outside the working directories
<path>: Writes outside the working directories are blocked (permissions.blockWritesOutsideWorkingDirectories)
Writes to Claude Code settings files are blocked while permissions.blockWritesOutsideWorkingDirectories is on
```